# Timeline: How the claude-api Skill Spread Beyond Claude Code

The claude-api skill, also called the Claude API skill, is Anthropic's package of working knowledge for writing code against the Claude API. Its rollout happened in stages.

**Stage one: Claude Code, in March.** The skill was first introduced in Claude Code. This release came before any of the partner integrations described below.

**Stage two: four partners bundle it.** Anthropic then announced that CodeRabbit, JetBrains, Resolve AI, and Warp were bundling the skill. The stated aim was to give developers production-ready Claude API code in the tools they already use.

**Availability at the announcement.** Anthropic listed six places where the skill was already present:

1. Claude Code
2. CodeRabbit
3. JetBrains
4. Junie
5. Resolve AI
6. Warp

**Open to other tools.** The list can grow, because any coding agent can bundle the skill to give its users expertise around the Claude API. The skill is open source at anthropics/skills, and Anthropic's bundling guide walks through the setup in about 20 lines of CI (continuous integration).

**Ongoing updates.** According to Anthropic, the skill stays current as its SDKs (software development kits) change. Anthropic describes the effect this way: "When a new model is released or the API gains a feature, Claude already knows." For tools that follow the bundling guide, Anthropic says the skill stays current automatically.